While reviewing an OpenTelemetry trace, a site reliability engineer spots the same streaming call twice in one Claude Managed Agents session. She files it as a dropped connection followed by a retry.

The duplicate comes from a custom tool, one that the application runs itself. The first `anthropic.sessions.events.stream` span covers the turn that ends with `requires_action`, where the agent waits for that tool. The `sessions.events.send` request delivering the `user.custom_tool_result` starts the next turn, and the Claude Cookbook's Python client loop reopens the event stream to read it. One custom tool round trip therefore yields two stream spans:

```
anthropic.sessions.events.stream  [CLIENT  UNSET  1.24s]
run_tool get_latest_version  [INTERNAL  UNSET  0.00s]
anthropic.sessions.events.send  [CLIENT  OK  0.28s]
anthropic.sessions.events.stream  [CLIENT  UNSET  3.48s]
```

`UNSET` is expected on every `events.stream` span, so she alerts only on `ERROR`. This tracing is in beta, and span names can change between versions.